**SDK timeout and retry settings as latency controls**

The timeout and retry settings on a Claude API SDK client influence how long the slowest tasks take, so they should be compared with the application's latency target. Rate-limit headroom, meaning spare capacity below the rate limits, is the companion measure. Without it, requests that receive a 429 response and get retried can end up forming the latency tail themselves.